When two open pull requests share a head commit, a green status on one would unblock both, because commit statuses belong to a SHA and not to a PR. Two measures close this gap. No status is posted on a PR whose base is missing from `protected_bases` (the default branch, unless configured otherwise), and `success` is held back as long as another open PR aimed at a protected base has the same head. This is the sibling-PR guard in Agent Approval Check from anthropics/claude-code-action.